**Linked** is the status that a cloud account's page shows in Anthropic's Verification Portal when linking has succeeded. You see that page right after clicking **Done** at the end of the linking flow for an AWS account, Google Cloud project, or Azure subscription. When the page displays a different status, or you get an error, look up the fix in the Linked cloud accounts troubleshooting guide.